An agent log from Claude Opus 5.6 might show reasoning after the second tool result and none after the first or third. That uneven pattern is expected on Claude Platform. Claude judges which results need more thought, and it often moves straight on if the following call is obvious. This judgment is a property of adaptive thinking, and the between-call reasoning it governs is named interleaved thinking, which forms part of adaptive thinking.